From roughly one week to 75 minutes: that is the change Anthropic's case study reports for the last-mile work on a single playable ad, meaning the human effort left after AI's portion. The full job had previously needed about a month of human planning, design, creative coding and iteration. The reduction came when Sett made Claude, specifically Opus 4.5, the core model of its agentic system.